Fatima maintains a nightly job that mirrors her organization's Claude API settings into an internal inventory. It re-syncs a trace export entry only when the modification timestamp moves, and it recently missed a workspace that a colleague added.

On a Claude API telemetry destination (a registered OpenTelemetry endpoint), `updated_at` records the last change to configuration or state, with specific rules. Changes to `delivery_health`, the record of recent delivery results, leave it alone. Adding or removing a single workspace on the destination's list leaves it alone too, which explains the miss. An update that changes the workspace list does move it. So does any update that sets a header value, even when the value is identical to the previous one.

Fatima's job therefore can't treat an unchanged `updated_at` as proof that the workspace list is the same, nor a newer one as proof that a header value differs.